**Staging and production use separate Claude API keys. My manager wants to know how much traffic and spend comes from staging alone. Where do I look?**

Open the Usage and Cost pages of the Developer Console and group by API key. Anthropic added that grouping option to both pages on December 4, 2024. Because your two environments already have their own keys, grouping by API key splits the figures between staging and production. The Usage page answers the traffic half of your manager's question, and the Cost page answers the spend half.